**Why an older custom role still grants chat**

An admin reviewing a long-standing Claude Enterprise custom role may find that it grants chat on web, desktop, and mobile even though nobody ever selected that option. The reason is the default: every custom role starts with the Chat capability on, and roles that predate the capability received it as well. Removing it takes a deliberate edit of the particular role, switching the Chat toggle off.